The Terraform run finished cleanly, yet Kwame, a developer working from his company's office, cannot reach the new Claude apps gateway from his laptop.

Two things decide this in the gateway's AWS Terraform module (`examples/gateway/aws/terraform` in anthropics/claude-code). First, the Application Load Balancer (ALB) is internal, and its security group admits only the address range given in the `corporate_cidr` variable, on port 443. That value is set in `terraform.tfvars`, and Kwame's traffic has to come from within it.

Second, reaching the ALB from on-premises requires existing routing into the VPC, through Direct Connect or a VPN. The module does not create that plumbing; the operator or the network team owns it. Kwame's next step is to ask whoever runs the network whether his office is routed into the VPC and falls inside `corporate_cidr`.